A private equity associate must put the same questions to a few hundred company documents, and opening them one by one would take far too long. Hebbia's Matrix lets users analyze hundreds of documents simultaneously. Anthropic's Hebbia case study lists four ways in which Claude helps when a user inputs a query. Claude generates prompts for complex analysis. Claude Haiku provides metadata and quick summaries. Claude offers detailed analysis of technical documents. Claude also enables natural language interaction, so users don't need to write technical prompts. The associate could therefore ask her questions in plain words, use the Claude Haiku summaries for a quick view of each document, and rely on Claude's detailed analysis for the technical ones. The case study gives no version numbers for these models.